Transcripts, summaries, quotes and decisions are the four things from a user's meetings that one Claude marketplace plugin says it puts into Claude. Its listing adds the words "with sources" after naming them. The plugin described this way is Tactiq, which works with calls held on Zoom, Microsoft Teams and Google Meet.